A minimal `mcp_toolset` contains only its two required fields, `type` and `mcp_server_name`. In the Claude Messages API's MCP connector (beta), placing this object in the `tools` array enables all tools from the named remote Model Context Protocol server with default configuration. The system defaults apply: `enabled` is `true` and `defer_loading` is `false`. The name must match a server in the request's `mcp_servers` array.

```json
{
  "type": "mcp_toolset",
  "mcp_server_name": "google-calendar-mcp"
}
```